Tracing a claim about an approval back to the FDA letter itself, or getting the programs in a given indication from a landscape query, are two outcomes used to illustrate a three-step workflow. After a user asks in plain language, Claude first resolves which entity is meant, next pulls its canonical records, and finally reads the primary source. This account comes from the Claude marketplace listing for Maven Bio, a life sciences data plugin, and it specifies no Claude model version.